Marcus maintains the web tool a music school uses for online lessons. Teachers have asked for two changes: the lesson should end for everyone once the host leaves, and there should be a short pause before the app joins on its own.

The tool is built on `@zoom/videosdk-react`, and both requests map to the options object passed last to its `useSession` hook. The Zoom plugin's React Hooks reference lists six keys:

```tsx
{
  disableVideo: false,
  disableAudio: false,
  language: "en-US",
  dependentAssets: "Global",
  waitBeforeJoining: 0,
  endSessionOnLeave: false,
}
```

`endSessionOnLeave` controls whether the session ends when the host leaves, so Marcus sets it to `true`. `waitBeforeJoining` is the delay before auto-joining, so he raises it from `0`. The remaining keys are `disableVideo`, `disableAudio`, `language` (shown as `"en-US"`) and `dependentAssets` (shown as `"Global"`).